When a user of Anthropic's commercial-legal plugin says "onboard me", "let's get started", "set up the plugin" or "configure commercial contracts", the request calls for the setup interview. The same holds on first use, or whenever the team's profile file at `~/.claude/plugins/config/claude-for-legal/commercial-legal/CLAUDE.md` is absent or has unfilled template placeholders left in it. In each of these situations the skill to use is cold-start-interview, from the GitHub repository anthropics/claude-for-legal.